**How a relaying channel sorts each incoming message**

A message from an unknown sender is discarded before anything else happens. A message from an allowed sender that looks like `yes <id>` or `no <id>` becomes a `notifications/claude/channel/permission` verdict. Only the text left over reaches Claude as chat through `notifications/claude/channel`. The first step, in TypeScript with `allowed` as the set of trusted sender IDs, is:

```ts
if (!allowed.has(message.from.id)) return  // gate on sender first
```

This sequence belongs in the inbound handler of a Claude Code channel, an MCP server with permission relay. The feature is a research preview, and Team and Enterprise organizations enable it explicitly.